To save work, Noor's sync job for a coding-education site refreshes a customer's cached standing with Anthropic only when the record's last-modified time has moved. Some customers now show stale values.

The timestamp is `updated_at` on a Claude API user profile, the record that `POST /v1/user_profiles` creates for an end customer. It is in RFC 3339 format, for example `2026-03-15T10:00:00Z`, and says when the profile was last modified. It normally also updates shortly after Anthropic gives the profile an approval or withdraws one. Other changes to the statuses that Anthropic reports do not always update it.

An unchanged `updated_at` therefore does not show that a status is unchanged. Noor's job should read the status it depends on directly from the profile and compare that value with the cache, rather than watch the timestamp.